**Worked Example: One Overtime Question Through wage-hour-qa**

Suppose an HR business partner asks, "Do we have to pay overtime for this role?" about an employee who works in Washington. The question goes to wage-hour-qa, a skill (a set of instructions for Claude) in the employment-legal plugin of Anthropic's claude-for-legal GitHub repository. The skill directs Claude through the following stages.

**Scope.** The question concerns a specific employee, so the jurisdiction is where that person works. Claude is to answer for Washington. The skill covers the relevant jurisdiction or jurisdictions only, and it produces a 50-state survey only when the user requests one, which this user did not.

**Research.** Recalling Washington's overtime rule from memory is ruled out. The instructions call for Claude to research a primary source, cite it and verify that it is current. If currency cannot be verified, Claude is to say so.

**Answer.** The response follows the skill's template:

```
**[Jurisdiction]:** [The researched rule, one paragraph, with pinpoint cite
and currency note.]

[If close call or shifting law: the flag.]

[If the answer differs in other footprint jurisdictions: one line noting that,
and whether the differences are material.]
```

The "footprint" is the list of jurisdictions where the company has employees. A difference elsewhere in that footprint earns a single line, which is well short of a survey.

**Close.** Claude finishes with a next-steps decision tree, following the `## Outputs` section of the plugin's CLAUDE.md configuration. The skill treats this tree as the output and leaves it to the lawyer to select among its options.